**Avoiding copy/paste mistakes in a Zoom OAuth browser demo**

Copy/paste mistakes in a browser demo of a Zoom Team Chat integration can be avoided by letting the app carry out OAuth from start to finish. That means four steps in the app, in this order: state verify, callback, code exchange and token store. The recommendation appears among the common pitfalls in the Zoom plugin's team-chat skill, part of a partner-built plugin for Claude.